A user may want Claude to keep its explanations short every time, or to ask clarifying questions before it begins any task. Such a wish isn't tied to one kind of work, so it needs a setting that covers all of the user's interactions. In Claude, that role belongs to custom instructions, which hold general working preferences and apply across the board. A rule meant for only one type of task fits better in a skill.